# How to tidy up and find things in Claude Code

These steps use commands added to Claude Code in versions 2.1.121, 2.1.122 and 2.1.126.

**Remove a project's state.** The command `claude project purge [path]` arrived in 2.1.126. It deletes everything Claude Code holds for a project: transcripts, tasks, file history and the config entry. Its options are `--dry-run`, `-y/--yes`, `-i/--interactive` and `--all`. Since transcripts and file history are among the things deleted, start with a dry run:

```bash
claude project purge --dry-run
```

**Clear leftover plugin dependencies.** Dependencies that were auto-installed for a plugin can end up orphaned. From 2.1.121, one command removes them:

```bash
claude plugin prune
```

When uninstalling, `plugin uninstall --prune` cascades.

**Find the session behind a pull request.** Open `/resume` and paste the PR URL into its search box. Claude Code 2.1.122 and later locates the session that created the PR. GitHub, GitHub Enterprise, GitLab and Bitbucket URLs all work.

**Locate a skill in a long list.** Run `/skills` and start typing. The type-to-filter search box added in 2.1.121 narrows the list without scrolling.

**Check token usage in VS Code.** Run `/context`, which has opened a native token usage dialog there since 2.1.121.

**Make `/copy` work in iTerm2.** Run `/terminal-setup`. As of 2.1.121 it enables iTerm2's "Applications in terminal may access clipboard" setting, so `/copy` works, including from tmux.